An RBAC group's visibility policy is reported in the Claude Compliance API as pairs of a facet and an audience. The audience can be `"everyone"`, `"members"`, `"none"` or `"unspecified"`, and it sits in the `audience` field. The facet granted to that audience can be `"view_members"`, `"share_with"`, `"discover"` or `"unspecified"`, and it sits in `visibility_type`.

```json
{
  "policies": [
    { "audience": "members", "visibility_type": "view_members" },
    { "audience": "none", "visibility_type": "share_with" }
  ]
}
```

These pairs are the entries of `policies` on a `group_visibility_updated` activity from `GET /v1/compliance/activities`.